A molecular biologist records how much light her samples absorb at given wavelengths, along with concentrations and ratios. She wants one agreed table layout for these readings.

For spectrophotometry, the flattening guide of the instrument-data-to-allotrope skill, in the Bio-Research plugin of Anthropic's knowledge-work-plugins repository, gives a standard column set for tables flattened from ASM (hierarchical JSON):

```
sample_id, wavelength_nm, absorbance, pathlength_cm, concentration,
concentration_unit, a260_a280_ratio, a260_a230_ratio,
analyst, measurement_datetime, instrument_serial_number
```

The set has eleven columns. `wavelength_nm` and `pathlength_cm` carry their units in their names, and `concentration` has a separate `concentration_unit` column. Two ratio columns are included, `a260_a280_ratio` and `a260_a230_ratio`. Under the guide's rule that each measurement is one row with metadata repeated, `analyst`, `measurement_datetime` and `instrument_serial_number` are filled in on every row beside `sample_id` and `absorbance`.